**Q: I was told that once the claude.ai admin console has managed settings, putting `remoteControlAtStartup: false` on a device is pointless. Is that still right for Claude Desktop?**

No. Claude Desktop v4.4212.0 (2026-10-29) changed this for three settings: `disableBrowserExternalNavigation`, `browserExternalPageTools` and `remoteControlAtStartup: false`. When they are in a device's Claude Code managed settings, they apply even when the claude.ai admin console also has managed settings. The device's managed settings can be the `managed-settings.json` file or its MDM or HKLM policy. In the file, the setting you asked about looks like this:

```json
{
  "remoteControlAtStartup": false
}
```

For `remoteControlAtStartup`, the change covered the value `false` specifically.